An expense earns the "missing receipt" flag when it is above 25 in the business's currency, carries no attached document, and has no receipt file that agrees on amount (± 0.50) and date (within 3 days). If such a file does turn up, the note reads "receipt on file" instead. Missing receipts are listed for the user, who has two ways to settle each one: provide the file, or mark it "receipt not required", for example a recurring auto-pay with no receipt. These thresholds are those of the month-end-prep skill in Anthropic's Small Business plugin.